**Q: Data room full of documents, need an issues list. Which Corporate Counsel Plugin command?**

Use the diligence issue extraction command from the M&A module of Anthropic's Corporate Counsel Plugin (`corporate-legal`, in the claude-for-legal repository):

```
/corporate-legal:diligence-issue-extraction [folder]
```

The command takes a folder and reads the documents from the virtual data room (VDR), the document repository used for due diligence on a deal. It extracts the issues in your house format and organizes them by category. The underlying skill is named diligence-issue-extraction. Like every output of the plugin, the extracted issues are a draft for attorney review, so a lawyer still verifies them and decides what they mean for the deal.